The IT generalist at a catering company was told to "get visibility into our Claude usage." It turns out that two programmers work in Claude Code, a menu-costing agent is built on the Agent SDK, and office staff use Cowork. He opened the OpenTelemetry tracing guide for the Claude API and Anthropic SDK and found no steps for any of them.

That guide covers tracing of Messages API requests, tool uses, and Managed Agents sessions. The three products in use at the company each have a separate guide:

- Claude Code monitoring: https://code.claude.com/docs/en/monitoring-usage
- Agent SDK observability: https://code.claude.com/docs/en/agent-sdk/observability
- Cowork activity monitoring with OpenTelemetry: https://support.claude.com/en/articles/14477985-monitor-claude-cowork-activity-with-opentelemetry

If the company later builds an ordering app directly on the Messages API, the SDK tracing and API tracing setups apply to that app.